During code review, a junior engineer at a logistics firm asks why a colleague passed a small arrow function to a text replacement when the variable alone would be shorter. The line inserts a minified library into the HTML of a shipment picker that appears in Claude chats.

The picker is an MCP-app widget, and the line follows the `build-mcp-app` skill from Anthropic's `mcp-server-dev` plugin, which inlines the `@modelcontextprotocol/ext-apps/app-with-deps` bundle at a placeholder comment:

```ts
const widgetHtml = readFileSync("./widgets/widget.html", "utf8")
  .replace("/*__EXT_APPS_BUNDLE__*/", () => bundle);
```

The function has to stay. `String.replace` interprets `$…` sequences when the replacement is a bare string, and the minified bundle is full of such sequences, so passing `bundle` directly would have them treated as replacement patterns. The skill calls the `() => bundle` replacer form important for exactly this reason.